Swapping one string looked like the entire upgrade for an insurance-claims agent moving from `claude-fable-5-1` to `claude-fable-5-2`. A reviewer asked what could break, and four items needed checking.

First, Claude Fable 5.2 enforces the history-editing check, which rejects conversations whose earlier turns were altered, for every account. The agent must stop rewriting old claim notes.

Second, no earlier model reads Claude Fable 5.2's thinking blocks (its saved reasoning), Claude Fable 5.1 included. A fallback to an older model cannot use them.

Third, the `computer_20251124` computer use tool returns a 400 on every platform except Amazon Bedrock. Its replacement is `computer_toolset_20260801`.

Fourth, with the advisor tool, where the working model (the executor) consults another, a Claude Fable 5.2 executor accepts only `claude-fable-5-2` or `claude-mythos-5-2` as its advisor.